A report that stops mid-sentence on screen is one possible result when a Claude API stream is cut off, because an interruption can leave the application with only some of the content. Python SDK streaming code should expect this case, known as a partial response, and decide how to treat it. It should also set timeouts suited to the application. One approach flags whether the stream finished:

```python
complete = False
try:
    with client.messages.stream(
        model="claude-opus-5-6",
        max_tokens=64000,
        messages=[{"role": "user", "content": "Write a project report"}]
    ) as stream:
        for text in stream.text_stream:
            print(text, end="", flush=True)
        complete = True
except anthropic.APIConnectionError:
    print("\nConnection lost; the text above may be incomplete.")
```